Once a quarter, a script at a physiotherapy clinic network gathers staff work sessions with Claude into a searchable knowledge base. The first run surprises its author: nothing from laptops is older than a month, and sessions from Claude add-ins are missing altogether. The network's Claude Enterprise organization has HIPAA readiness enabled.

That setting explains both gaps. The script calls the local session endpoints of the Compliance API, which return transcripts of sessions that users run on their machines or in Claude add-ins. With HIPAA readiness enabled, an organization gets local session data for Cowork and Claude Code only, and the data is stored for 30 days. The script has to run more often than every 30 days to avoid holes, and other products' local sessions will stay absent.

A second exclusion is separate from HIPAA readiness: any session for which zero data retention is in effect is left out of Compliance API session transcripts.